When a Claude user still sees the usual Connect prompt for a connector that colleagues got automatically, one cause is an email address with no matching account in the connected service. Users whose email does match skip both the sign-in page and the consent screen, and find the connector ready on first use. A sensible rollout check is to have two or three people verify the connection and send a real request ahead of any organization-wide announcement. This is the user experience of Claude-issued auth, the beta identity source in Enterprise-managed auth for Team and Enterprise plans.